**Which package versions bring previews, toolkits and the approval gate**

Token previews through `event_deltas` and the session event helpers first shipped in `@anthropic-ai/sdk` 0.109.0, which makes it the minimum version for the app described here. The `defineToolkit` / `Tools` API and the approval gate on `useExternalStoreRuntime` begin with the `@assistant-ui/react` 0.14.27 line. That is also the version against which the copy-in components in `components/` were generated, under AgentbaseAI Inc.'s MIT license:

```bash
npx assistant-ui add ...
```

These versions, along with Node 22 and the Next.js 16 App Router, apply to the assistant-ui quickstart for Claude Managed Agents in anthropics/claude-quickstarts.